`openshell-policy-advisor`, the NVIDIA OpenShell skill for handling policy denials, begins its procedure with two steps that gather information. After a request fails with `policy_denied` and the user's task still needs it, the agent reads the file `/etc/openshell/skills/policy_advisor.md`. It then inspects the sandbox's current policy at `http://policy.local/v1/policy/current`. Both steps come before any proposal is submitted.